Column names of a payer's CSV claims extracts can be listed with `duckdb -c "DESCRIBE SELECT * FROM read_csv_auto('<glob>')"`, and Parquet files on S3 or GCS can be previewed by selecting from `read_parquet('s3://…/*.parquet') LIMIT 100`. When a user instead says the claims are in a warehouse or lake such as Snowflake, Databricks, Redshift or BigQuery, Claude needs a read role, since that is a SQL endpoint. These steps come from the LOAD-CLAIMS guide of the fraud-detection skill in anthropics/healthcare.